# Omitted settings: the Claude Tag API versus Terraform

A setting left out of a request means one thing to the Claude Tag API and another to the Anthropic Terraform provider. The API is in beta and limited to Claude Enterprise organizations. Called directly, it leaves an omitted setting as it was. The provider's `anthropic_beta_claude_tag_slack_channel` and `anthropic_beta_claude_tag_slack_workspace` resources both require a `settings` argument, and an apply clears any of five settings missing from it: `enabled`, `instructions`, `model`, `environment_id`, and `guest_policy`.

Clearing removes the value stored on that channel or workspace, which then inherits the setting. The old value cannot be recovered. An empty `settings = {}` clears all five in one apply.

Two of the five affect when Claude responds in Slack. The first is `guest_policy`. If the stored policy was `restrict`, clearing it can let Claude answer while a Slack guest is present in the channel.

The second is `enabled`. Claude is on when none of the levels at which settings are stored sets it, so the outcome of an omission depends on both the stored and inherited values:

| Stored value | Result of clearing |
| --- | --- |
| `false` | Claude turns on, unless the inherited value is `false` |
| `true` | Claude turns off if the inherited value is `false` |

Writing `enabled = false` in the configuration is how you keep Claude off.

A channel's reply mode is handled the other way. When `reply_mode` is missing from the configuration, the channel keeps the value it already has, because it isn't among the five cleared settings.